**Managing a hiring workflow from a Claude conversation**

A hiring workflow kept in Breezy can be managed through Claude, starting with the creation of a job and extending to reports on hiring activity. Doing so requires a connection between Claude and Breezy. The plugin that supplies this connection appears among the plugins on the Claude marketplace under the name Breezy HR MCP.